Each morning, the developer of a bakery chain's shift-scheduling agents forwards warning emails by hand to the operations lead and a contractor. When she is on leave, neither of them hears anything.

Her self-hosted Claude Managed Agents server can mail them directly. Risk detection, which emails when a daily check finds new high-risk sessions or when it pauses an agent, sends to the list in `mail.recipients` (environment variable `CMA_MAIL__RECIPIENTS`). The setting is required, and every address on the list gets every alert. Each recipient sees the others.

Entries are bare addresses with no display name, so `ops-lead@example.com` is right and `Ops Lead <ops-lead@example.com>` is not.

```yaml
mail:
  host: smtp.example.com
  from: cma-server@example.com
  recipients:
    - dev@example.com
    - ops-lead@example.com
    - contractor@example.com
```

On Docker Compose and Kubernetes, she edits the settings file and restarts the server. A restart fails a check that is running.